**From discrepancies to balanced journal entries**

An unrecorded bank fee, interest income missing from the books, a payment made twice: these are the kinds of problems that surface when a bank statement is compared with a chart of accounts. Fixing them takes journal entries that balance and that refer to the user's own account IDs. Cowork, the workspace in Claude, supplies such entries in correct format for the user to review. Alongside them it lists each discrepancy and shows the logic behind the reconciliation.